Nine languages and platforms get automatic setup in one Claude hosting plugin: Node.js, Python, Go, Ruby, PHP, Java, .NET, Elixir and Rust, with static websites also covered. An app in a language outside that list can still be hosted, because Claude can create a server for it, install its requirements and run it on that server. These capabilities are listed for Ample Computer in the Claude marketplace.